**Can I skip straight to `labels` and ignore `type`?**

Read `type` first, since it says whether Anthropic read the file's Microsoft Purview sensitivity labels. In the `purview_sensitivity_labels` field of Claude's Compliance API (labels are in beta for Claude Enterprise), `found` means the results are in `labels`. The other values are `unreadable`, `not_applicable`, and `not_checked`, and any unlisted value counts as `not_checked`. In Python, for a parsed `record`:

```python
info = record.get("purview_sensitivity_labels")
if info is not None:
    kind = info["type"]
    if kind not in ("found", "unreadable", "not_applicable", "not_checked"):
        kind = "not_checked"
    labels = info["labels"] if kind == "found" else []
```

Even with `found`, the list holds at most 16 labels and can be empty or incomplete.